**Design note: a multi-agent approach to rare disease diagnosis at the Centre for Population Genomics**

**Setting.** The Centre for Population Genomics is a joint initiative of the Garvan Institute and the Murdoch Children's Research Institute. It studies how genomics can improve medicine and how the technologies can be implemented equitably across populations. Professor Daniel MacArthur said its projects include a partnership with underrepresented communities across Australia and a strong focus on better diagnosis of genetic disorders.

**Problem addressed.** MacArthur identified variant interpretation, and not DNA sequencing, as the limiting step. Interpreting a genetic variant depends on a small group of experts who gather evidence from databases, clinical registries, published literature and computational predictions, which can take many hours per variant.

**Partners.** His team was working with Anthropic and with researchers and engineers at the Murdoch Children's Research Institute and the Victorian Clinical Genetics Service.

**Structure.** The approach uses teams of AI agents, each specialised to search for one type of information relevant to a patient's diagnosis. One agent might check population databases, another searches clinical registries, and another monitors the published literature. MacArthur described the end state as something they were building towards: agents working together 24 hours a day and updating human curators whenever something could be relevant to a particular child's case.

**Role of people.** According to MacArthur, tools like Claude can weave complex types of information together in ways that human experts can use instantly and validate easily against the evidence. The goal, he said, is to let clinical curators make more sense of more data at the right time, without replacing expert human labor. His team regards AI empowering human expertise as the only way to make this work at scale.